An internal organization has a specific job for a platform that offers Enterprise Frontier Safeguards (EFS) to customers on Claude Platform: it carries the Claude API requests that the platform makes for its own use. These requests include no user profile ID. Customer requests work differently, since they carry the customer's ID in the `anthropic-user-profile-id` header and go through the workspace that matches that customer.